An expense app turns receipt text into merchant, date and total. Its developer built a pretend tool called `record_receipt` that never runs: the code made Claude call it and read the arguments as JSON. After an upgrade to Claude Fable 5.1, the trick returns a 400.

The workaround depended on `tool_choice` `{"type": "tool", "name": "record_receipt"}`. Claude Fable 5.1 rejects the `tool` and `any` types, and so do Claude Fable 5.2, Claude Mythos 5.2 and 5.1, Claude Opus 5.6 and 5.5, and Claude Sonnet 5.6 and 5.5.

When a forced call existed only to extract JSON, the replacement on the Claude API is structured outputs, configured through `output_config.format`. The developer removes the pretend tool and the forcing `tool_choice`, and requests the receipt JSON through `output_config.format`. Switching to `{"type": "auto"}` suits tools that really execute, and it does not guarantee a call.